**Q: I've just connected MYOB, so the pulse should show my bank balance along with revenue, right?**

Revenue yes, bank balance no. The business-pulse skill in Anthropic's Small Business plugin states that no cash balance exists in MYOB, so Claude is told to leave the cash line as "not available from MYOB".

The other figures are covered. Month-to-date revenue and the profit and loss trend come from `myob_get_profit_loss`, but the financial year has to be resolved first with `myob_get_financial_year_dates`. Receivables and overdue amounts, meaning what customers owe and what is past due, come from `myob_get_outstanding_customer_balances`.